Seeing `invalid_client` on refreshes and `unauthorized_client` on code exchanges at the same time suggests one shared cause in the beta for signing in with Claude. The refused code isn't used up, so it can be submitted again until it expires, and refresh tokens that haven't lost validity can recover. Open the app's **Permissions** tab and check **Offline access**: disabling it can block refreshes, and it blocks exchanges for `offline_access` requests that were approved beforehand. Switching it on again is the fix for both.